Liabilities (with their exposure and interface membership), charge, and hydrophobic surface by face can all be compared against public reference proteins, as can a heuristic half of one further item and the notes on absorbance at 280 nm and host. In the numbering of the `binder-gauntlet` skill's Part B, these are B1, B2, B3, half of B4 and part of B8. No reference values exist for B5–B7 or B9 in Anthropic's Binder Gauntlet back-tests, since those items depend on tools the back-tests page does not assume.